**Read a few files, then ask for a plan**

Imagine a refactoring agent on the Claude Messages API that has opened three source files and not yet changed anything. This is a good point to bring in a higher-intelligence model, because some exploratory reads now sit in the transcript. If the resulting plan trims tool calls and overall conversation length, the agent gains intelligence while cost stays similar. The mechanism is the advisor tool (`advisor_20260301`, beta), and this early consultation is the first of two timings behind its benefit on coding and agent tasks.